One prerequisite creates a conflict for some customers. HIPAA readiness depends on having a Business Associate Agreement (BAA) with Anthropic, and with that BAA a certain beta is currently not offered on two platforms: Claude Models on Google Cloud (Google managed) and Amazon Bedrock. A customer who runs it on one of them today checks with the Anthropic account team first and holds off on HIPAA readiness until then. The beta in question is Enterprise Frontier Safeguards (EFS).